**For a negative test I want to tamper with `user_profile_id` on an Access Transparency event. Which edits should my verifier catch?**

All three kinds: deleting the field, inserting it where it wasn't, and altering its value. In Anthropic's transparency log (beta), an optional field that is removed from, added to, or changed in a served Activity Feed event causes verification to fail, whichever leaf the log holds for that event.

One condition applies. The guarantee covers verifiers that rebuild a leaf version containing the field, which for `user_profile_id` is version `0x02`. Take deletion as the example: the log's `0x02` leaf included the key, so entries rebuilt without it hash differently under both `0x01` and `0x02`, and the inclusion proof matches neither.